**A second tag beside `tags.claude_apps[<key>]`**

`tags.claude_apps[<key>]`, the group-by value that includes chat and session tags, changes limits as soon as any other tag joins it, project tags included. Claude Platform's Usage and Cost Analytics API (beta header `analytics-usage-cost-2026-08-24`) then applies the limits for grouping with another dimension, so the longest range is 3 days. An example is:

```
group_by[]=tags.claude_apps[cost_code]&group_by[]=tags.claude_project[team]
```

Both entries count toward the limit of five tags, and neither counts toward the limit of five dimensions in `group_by`.